"Antagonistic research" is Evan Magnussen's name for one stage of Garner Health's standardized software development lifecycle. Magnussen is the healthcare technology company's platform engineering manager. In this stage a Claude Code agent pressure-tests its own assumptions. It comes after the agent has explored its available context and committed context files to the repository, and before implementation begins. The term appears in Anthropic's article "Running auto mode in production," dated August 7, 2026.